**Letting an unattended script clear every confirmation**

A script with no human reviewer can grant each permission request once a Claude Managed Agents (beta) session pauses. This is appropriate only when the session has no custom tools and isn't running in a self-hosted sandbox. Inside a Python loop over the event stream, each `session.status_idle` event supplies a `stop_reason`. The script leaves the loop on `end_turn`, and on `requires_action` it sends a `user.tool_confirmation` per waiting ID:

```python
if stop_reason.type == "requires_action":
    for event_id in stop_reason.event_ids:
        client.beta.sessions.events.send(
            session.id,
            events=[
                {
                    "type": "user.tool_confirmation",
                    "tool_use_id": event_id,
                    "result": "allow",
                },
            ],
        )
```